"Any of these 30 workspaces, but only this one model" fits in a single request to the beta Usage and Cost Analytics API on Claude Platform. The 30 workspace IDs go in one list filter, where matching any value is enough (OR) and the ceiling is 100 values. The model goes in another filter, and usage must satisfy both (AND). No `group_by[]` is required for filtering to work, and most groupable dimensions offer a matching filter.